**One more value to carry forward when resuming with server tools**

A resumption token may not be the only value that a resuming request needs. Suppose a turn on the Claude API has paused twice under the Resumable Messages beta, and its responses returned container information along the way. The next resuming request has to include the most recent container ID, and so does any request that resumes the turn after it. The trigger for this rule is a `container` object in any response of the turn.